Three products share one codebase at a solar installer: a simple FAQ bot, a permit research helper that reads many pages, and a long-running agent that prepares bids. Each needs live internet information, and the lead developer must pick a tool type string for each.

Claude's web search tool comes in three versions:

- `web_search_20250305` provides basic web search, which may be enough for the FAQ bot.
- `web_search_20260209` is where dynamic filtering begins: Claude runs code that discards irrelevant results before they enter the context window, cutting tokens on search-heavy work like permit research. Filtering needs a Claude 4.6 or later model, or Claude Mythos Preview.
- `web_search_20260318` keeps dynamic filtering and adds response inclusion control for agentic workflows, which matches the bid agent.

One difference comes with the newer strings: `web_search_20260209` and later are not eligible by default for Legacy ZDR (Zero Data Retention), EFS ZDR or HIPAA readiness.